**Decision guide: a linked customer is refused. Fix it, wait for a link, or pay yourself?**

Use this when the Claude API answers a linked billing request (Claude Platform OAuth, beta) with 403 `user_profile_billing_not_authorized` or 403 `user_profile_not_billable`. Treat the two codes as a pair: when a request matches causes of both, say a wrong credential for a customer who isn't linked either, the API can return whichever. If one code's causes don't account for the refusal, go through the other's.

Once the request's profile and credential are confirmed, the connection status, which describes the tie between the customer's Claude organization and your user profile, sorts the causes of `user_profile_billing_not_authorized`.

| Status | Meaning | Next step |
| --- | --- | --- |
| `not_connected` | No link through this app; a link through another of your apps, such as a separate test app, doesn't carry over | Customer links through this app |
| `disconnected` | Connection ended; profile shows as **Unlinked**; `last_revoked_reason.type` says why | Customer links again |
| `connected` | Possibly a brand-new connection, or a token from an earlier one | Wait until about 10 seconds after the exchange, or use the new connection's token |

An earlier connection's access token stays tied to that connection and can also produce 401 `authentication_error`. When a `connected` customer is refused for neither reason, send a refused request's ID to Anthropic support or your account team.

**Serving the customer meanwhile.** Under `not_connected` or `disconnected`, only you can be billed. Resend with `bill_to: "self"` inside `billing_policy`, authenticated as your operator service account, never with the customer's access token. This option is closed to organizations that Anthropic has limited to billing customers, because they can't pay for requests themselves.